MCP connector is the name of a Claude API feature that removes one piece of integration work: building an MCP client. MCP is the Model Context Protocol, an open standard for how applications provide context to language models. With the connector, API users reach MCP servers directly from the Messages API, bringing in MCP-compatible tools and services. Tool calling is among the features it supports. The MCP connector is available in beta.